A real estate agent bought a Windows laptop with an Arm processor and, without noticing, installed the Claude build meant for x64 computers. His nephew later pointed out the mismatch, and the agent wondered whether he had to track down the other build himself.

Claude Desktop's own updates make the switch. From version 18.35363.0 on, the x64 version of Claude on a Windows on Arm computer moved to the Arm version at its next update. The change was reported in the release notes for v18.35363.2, dated 2026-12-04, which also cover 18.35363.0. For the agent, this meant reaching 18.35363.0 or later on the x64 version and letting the next update install, which would bring the Arm version to his laptop.